Matteo's formatting bundle for a Claude Enterprise newsroom has no servers or command-line tools, yet after upload it is not rated in the mildest category. It does include a root `workflows/` folder and a skill that approves some tools in advance.

The rating is the `reach` field of the Plugin object in the Claude Plugins API. A version that is not `remote` (no MCP server or CLI) is `privileged` if it declares a hook of any type, even one that posts to a URL, a monitor, language server, Claude Code workflow, or settings. Any file in a root `workflows/` folder counts as a workflow. Frontmatter in a skill, command, or other Markdown file also triggers it when `allowed-tools` has any value other than an empty one or one naming only `AskUserQuestion`, `TodoWrite`, and `ToolSearch`. The API serves Claude Enterprise organizations only, excluding Claude Console and HIPAA-readiness-enabled organizations.